**Q: `oid` vs. `azp` for a managed identity: any practical difference?**

For a managed identity, none. Its `azp` is unique to that identity, so in an Anthropic federation rule for Claude API access the two claims select the same caller.

Their meanings in a v2.0 Microsoft Entra token do differ. `oid` is the managed identity's object ID, identical to `sub`, and matching it authorizes one specific managed identity. That is the default. `azp` is the calling identity's client ID, and matching it authorizes every workload that shares one app registration. Since a managed identity's `azp` belongs to it alone, that broader reach doesn't apply to it. Whichever you pick, the rule's `audience` must still equal the token's `aud` exactly.